Infringement-triage, a skill in the ip-legal plugin of Anthropic's claude-for-legal repository, instructs Claude to ask which right is at issue before analyzing any factors. The choices are trademark, copyright, patent, trade secret or mixed. For a mixed matter, Claude is to run each right separately and not blend them. A common intake follows, covering four items: party posture (whether the user is the senior party or the accused), jurisdiction, timing and exhibits.